Repeated billing for output and tools running a second time are possible results of retrying on an Anthropic Python SDK message thread (beta). They come from the call restarting from the beginning, which is what a retry does after a failed automatic resume or after you left that resume's stream. A resumption token previously handed to the thread must be supplied once more in cases where your message wasn't kept by the thread.